Going without a five-hour usage limit on Claude depends on a condition: the account has to be verified. Until verification has happened, a temporary limit applies, and Anthropic warns that additional usage limits may apply as well. These terms belong to Ultra, the plan previously named Max 20x, and were stated in the Claude changelog on October 30, 2026.